# What happens to cached reasoning when a user replies

Thinking blocks are the reasoning segments that Claude returns when thinking is enabled. Prompt caching on the Claude API treats them unlike ordinary text. They belong to a short list of exceptions: a thinking block can't be cached directly with `cache_control`, a sub-content block such as a citation must be cached through its top-level block, and an empty text block can't be cached. A thinking block still reaches the cache indirectly, when it sits in a previous assistant turn and is cached alongside other content. Reading it back counts toward input tokens.

Consider a coding agent that has finished several tool calls, after which the user types a new instruction. That instruction is a non-tool result, and the outcome depends on the model.

- **Preserving models.** Claude Opus 4.5 and later Opus models, Claude Sonnet 4.6 and later Sonnet models, Claude Haiku 5.5 and all Claude Fable and Claude Mythos models keep thinking blocks by default. The messages cache stays valid.
- **Other models.** All previously cached thinking blocks are stripped from context, and the messages after them are removed from the cache.

The tools and system caches survive in both cases.

A related rule covers drops in general. Whenever the API drops a thinking block that isn't preserved on a request, that request's cached prefix changes from the block's position onward. Blocks that the receiving model can read, returned unchanged, do no harm.

Configuration is a separate hazard. The thinking mode, and `budget_tokens` in extended mode, are rendered into the prompt, so editing them always invalidates cached messages. Changing `output_config.effort` can do so too. For either setting, the effect on the tools and system caches varies by model.